**I live far from the big tech hubs. Aren't the Claude Startups events all in-person things that Anthropic hosts?**

No. Anthropic groups the events for Claude Startups, its program for early-stage founders, into three kinds, and only the first is described as hosted by Anthropic's team. That kind covers Founder House, Founder Days, Builder Days, and hackathons. The second kind comes from the community: meetups and demo nights organized by founders building with Claude. The third, which Anthropic labels "From anywhere," is online content: livestreams, AMAs (ask-me-anything sessions), and on-demand sessions you can watch on your own time. That last group suits a founder who can't travel.